**Q: My agent's research briefs look great at a glance, with footnotes and all. Then I read closely, find problems, prompt again, and repeat. Is there a way out of that cycle?**

Outcomes in Claude Managed Agents (beta) is built to replace that manual loop of reading the output, spotting what is off and prompting again. It targets work that looks finished but has flaws: a topic with thin coverage, a quote that drifts from its source, or a citation to a press release instead of the original filing. Most of the feedback you give in those rounds could have been written down before the agent started. With Outcomes you write it once as a rubric, and a separate grader agent checks each draft against it.